A `str_replace` edit that finds no match, or a file request rejected for leaving the project root, still needs an answer sent back to Claude so that it can recover. For the Claude API's text editor tool and bash tool alike, the application returns a result block carrying the error text, with the flag `is_error` set to `true`:

```json
{"type": "tool_result", "tool_use_id": "...", "content": "<error text>", "is_error": true}
```